A team chat bot helps new contributors understand a code repository. Someone asks for a summary, remembers another file, then asks for a comparison, all within seconds. The developer wonders whether the bot must stitch those lines into one prompt.

A Claude Managed Agents session queues user messages on the server and processes them in order, so stitching is unnecessary. Open the session's event stream, send the messages back to back, and read that stream. In this TypeScript sketch, `openStream` and `sendMessage` are the app's own helpers for opening the Server-Sent Events connection and sending a `user.message`:

```ts
const stream = await openStream(sessionId);
await sendMessage(sessionId, "Summarize the README");
await sendMessage(sessionId, "Actually also check the CONTRIBUTING guide");
await sendMessage(sessionId, "And compare the two");
// Read that stream
```

The agent responds to all three as a coherent turn. The stream is opened first because it delivers only events that occur after it opens.